An organization may already hold External Storage for a given bucket, registered earlier through the Claude API's beta External Storage endpoints and not deleted since. In that situation the API answers with HTTP status 409. To locate the earlier registration, the caller lists the organization's External Storage with `GET /v1/organizations/external_storage`. The details attached to the response are of type `BetaStorageAlreadyRegisteredErrorDetails`, and the error code that identifies the conflict is `storage_already_registered`.